A static-site publishing assistant keeps losing its place. Claude changes into a folder, writes a file, then asks to read it, and the file isn't found. The developer launches a fresh shell for each command, so the folder change and any exported variables vanish between steps.

Claude's bash tool (`bash_20250124`) is meant to be backed by a persistent session: one bash process that the application keeps alive across tool calls. Session state is client-side, so maintaining it between turns is the application's responsibility. When every command runs in that one process, environment variables and the working directory carry over. This Python list shows a sequence that depends on it:

```python
commands = [
    "cd /tmp",
    "echo 'Hello' > test.txt",
    "cat test.txt",  # The session is still in /tmp
]
```

The third command finds `test.txt` because the session stays in `/tmp` after the first command moves it there.